Prices in a used bookshop's online store went on changing for several minutes after the owner told the shop assistant to halt a bulk repricing. The chat history looked correct, with the job marked as failed.

The repricing ran through async tools on the Claude Messages API, where a slow call first gets a `tool_result` with `status: "running"` and its outcome later. Ending such a call early involves two jobs, and the developer had done only one. The first is this block in `messages`:

```json
{
  "type": "tool_result",
  "tool_use_id": "toolu_01",
  "content": "Job 31: repricing. This tool call was stopped before it finished. Its outcome is unknown.",
  "status": "failed"
}
```

The block informs Claude that the call has ended and does nothing more. The application runs the work, so the second job belongs to its own code: cancel job 31 in whatever system is updating the prices.